While reviewing logs for a research assistant built on Vertex AI, Helen notices one odd reply from Claude. Where the model's readable reasoning usually appears, there is only a scrambled string, although the final answer below it looks normal. She suspects a corrupted response.

Nothing is corrupted. Her app uses extended thinking, which normally returns a thinking block with Claude's raw reasoning followed by a text block with the answer. Sometimes Claude's thinking process gets flagged by internal safety systems. In that case the assistant message contains a `redacted_thinking` block instead of the raw thinking text. The block's `data` field holds the actual thinking in encrypted form, which is the string Helen saw. She cannot read it, so her code should recognize `redacted_thinking` as an expected block type and handle it separately from readable thinking blocks.